**I assumed the scvi-tools skill in Anthropic's Bio-Research plugin was only for batch-correcting RNA-seq data. Is that all it covers?**

No, batch correction is just one of its intended uses. The skill's description names these tasks:

- data integration and batch correction, using scVI or scANVI
- ATAC-seq analysis, using PeakVI
- CITE-seq multi-modal analysis, using totalVI
- multiome RNA+ATAC analysis, using MultiVI
- deconvolution of spatial transcriptomics data, using DestVI
- label transfer and reference mapping, using scANVI or scArches
- RNA velocity, using veloVI

The description then adds a catch-all case: any deep learning-based single-cell method. Learning latent representations of single-cell data is also listed among the situations that call for the skill. It sits in the anthropics/knowledge-work-plugins repository on GitHub.